`triggered_by` is a required object on the selection record in Anthropic's claude-for-manufacturing plugin, the record of a buyer's choice among supplier bids. It says what started the sourcing event, and the supplier-bid contract gives it three forms:

```
{kind: quote, inquiry_ref, line_no, operation}
{kind: supplier_caused_flag, ncr_ref}
{kind: direct}
```

The `quote` form carries three further keys, the `supplier_caused_flag` form carries one, and the `direct` form has only `kind`.